StockPilot's weekly-report skill, in Anthropic's anthropics/cwc-workshops repository, gives a reason for building the inventory report with a single script: the CSV files are large, and `stock_levels` alone is about 67k rows. It warns against the alternative in these words: "Don't page through the data with tool calls — that's exactly the pattern this skill replaces."